Kenji is tallying a ballot in a Model Context Protocol (MCP) working group with twelve active WG Members, the group's sustained contributors. The question would change what the group covers, and a Core Maintainer has commented against it. He needs to know what counts as passing.

In an MCP working group's formal vote, quorum is 50% of active WG Members, which means six in Kenji's group. Routine matters pass by simple majority, but scope changes such as this one need a two-thirds majority.

The Core Maintainer's comment does not settle the result on its own: Core Maintainer feedback is advisory unless explicitly stated as binding, so Kenji should check whether it was stated that way. Whatever the outcome, every vote is documented with its rationale.